Brevo Skills – Automations.app is a plugin listed in the Claude marketplace. It bundles 12 skills for working with Brevo, and its listing names the areas they cover: contact consent, segments, email campaigns, automation, double opt-in, transactional email, testing, reporting and deliverability. Among the included skills are brevo-ab-testing, brevo-account-audit and brevo-campaign-drafts. The plugin's page at claude.com offers an "Add to Claude" link.